Two chores sit on a mobile developer's list. One is keeping her open code changes passing their checks and up to date, which is the same every day. The other is making a slow system faster, with no idea yet where the gains are. She asks whether one kind of automation suits both.

Boris Cherny, creator of Claude Code, separates them. Ramp's Austin Ray asked him in Office Hours with Boris Cherny about loops versus dynamic workflows, and he answered that loops are for repetitive work. Dynamic workflows, where Claude orchestrates subagents, are for dynamic work whose steps you don't exactly know ahead of time.

Cherny uses a loop to babysit his pull requests, fix the CI and rebase them automatically. He uses dynamic workflows for things like system optimization, where you don't necessarily know what the next optimization is.